An online learning platform exposes its course-content MCP server to Claude Enterprise through an MCP tunnel installed with Helm. The tunnel was compromised, archived and uninstalled, and the engineer has listed the Secrets that hold its tokens and certificates. Now they have to go, with some proof that nothing was missed.

Run the delete and then the check:

```bash
kubectl -n mcp-tunnel delete secret mcp-tunnel tunnel-connect
kubectl -n mcp-tunnel get pods,secrets
```

Edit the first line so that it names every credential Secret you found. If the listing also showed `tunnel-setup`, `tunnel-ca` or `tunnel-tls`, add those names. The second line should show nothing from this install, with one exception: renewal pods that stay on Argo CD. Use the install's own cluster context, and its own name if it isn't `mcp-tunnel`.